**Q: Our repos use a mix of migration tools. When Claude tries to run a migration, what can the Blast Radius mod actually tell me about it?**

That depends on the tool. The Blast Radius mod for Claude Code recognises four migration commands by name: `manage.py migrate`, `db:migrate`, `alembic upgrade` and `prisma migrate`. For these, it lists the pending migrations using the tool's own status command, so the project's tool needs to be available (for example `python3 manage.py showmigrations`).

Any other `migrate` command is still held, with Proceed and Cancel buttons. In that case the report is only a note saying that the mod can't list the pending migrations for that tool.